`type: "json_schema"` is the value placed inside `output_config.format` to use JSON outputs, the structured outputs feature that sets the format of Claude's response. A `schema` sits beside it in the body of a request to `https://api.anthropic.com/v1/messages`:

```json
"output_config": {
  "format": {
    "type": "json_schema",
    "schema": {
      "type": "object",
      "properties": {
        "name": {"type": "string"},
        "email": {"type": "string"}
      },
      "required": ["name", "email"],
      "additionalProperties": false
    }
  }
}
```

The JSON is read from the response's text content block. Developers who use SDK helpers do not write this field by hand, because the helpers set it and parse the response into the developer's type.